**Who does what: the platform and the client in a Claude Managed Agents session**

Claude Managed Agents (beta, header `managed-agents-2026-04-01`) splits the work of running a session, an agent instance within an environment, between Anthropic's platform and the developer's code. Four areas show the split.

**Credentials for MCP tools.** The developer stores OAuth credentials in a vault and names that vault in the create request through `vault_ids` (Java `vaultIds`, PHP `vaultIDs`, C# `VaultIds`, Go `VaultIDs`). Anthropic refreshes the tokens, so the client needs no refresh logic for them. This applies when the agent's MCP tools require authentication.

**The sandbox.** Creating the session is the only step the developer takes. The platform begins provisioning the environment's sandbox at that moment, without waiting for a first event, and the agent's first tool call is therefore not held up by it.

**Spending.** The developer chooses a ceiling by passing the optional `budget` (`Budget` in C# and Go) at creation, with the amount in US cents, so `"500"` means $5. The platform keeps the running total, pricing all that the session consumes at public list rates, and stops new model requests when the total reaches `max_list_cost`. The developer should allow for a small overshoot, because the request that crosses the cap is completed first.

**Tool calls that run in the background.** Here the client takes on a change. Creating the session with `async_tools` (`asyncTools` in Java and PHP, `AsyncTools` in C# and Go) set to `{"type": "enabled"}` lets the agent continue working and respond to messages while its tool calls are running. Async tools alter how the client answers tool calls, so the handling code needs review before the option is switched on.